**A short glossary for persistent memory in Claude Managed Agents**

*Session.* A Managed Agents session begins with a fresh context by default, and the state that the agent builds up is gone when the session ends. The session is nevertheless a stateful resource: its transcript persists until the developer deletes it.

*Memory store.* A store lets an agent carry information from one session to the next, such as user preferences, project conventions, prior mistakes and domain context. Stores are part of the Managed Agents API. They have beta status on every model and on all four platforms that support them: the Claude API, Amazon Bedrock, Claude Platform on AWS, and Claude Models on Google Cloud (Anthropic managed).

*Beta header.* This is how Claude Platform gives access to experimental features and new model capabilities before they become part of the standard API. Because memory stores are in beta, requests to them need one. The value is `managed-agents-2026-04-01` on Amazon Bedrock and `agent-memory-2026-07-22` on the other three platforms.

*Memory tools.* On Amazon Bedrock, these are the agent's route to a store. The service runs the tools, and the store does not appear as a directory mounted in the sandbox.

*Zero data retention (ZDR).* Memory stores are not eligible for ZDR. A single exception exists, for self-hosted Managed Agents under Legacy ZDR.